**Self-hosted sandboxes and existing security controls**

Self-hosted sandboxes let a Claude Managed Agent execute tools inside a customer's perimeter, and Anthropic points to what is already there as a benefit. In its May 19, 2026 announcement, Anthropic says that network policies, audit logging and security tooling are already in place inside that perimeter. It also says that files and repositories don't leave it.